**Is there a setting in Claude I should change before asking for something big like a proposal presentation?**

Nothing is required, but there is an optional adjustment for complex, multi-step tasks. Open the model menu and raise the effort level, the setting that gives Claude more time to plan and reason through the task. Alternatively, turn on thinking if the model you are using has that toggle.

Either choice is meant to let Claude consider more sophisticated layouts and the narrative structure that runs across the slides. Because the thinking toggle depends on the model, check whether yours shows one before you look for it.